People who want Claude to exchange notes with their other AI agents, send email without leaving the conversation, work on docs with colleagues, pass tasks along, and carry memory and context between tools can find a plugin for those jobs in the Claude marketplace on claude.com. The common thread, according to its listing, is one inbox shared by the user, the user's team and the user's AI. That plugin is named Jetpost.